**Double execution of server tools: a fallback recovery pitfall**

Double execution of server tools is a pitfall on Claude Platform when an application recovers from a rejected fallback credit retry, the case in which the Claude API rejects a credit token. Recovery involves further retries, and the thing to avoid is server tools running again along the way. The documented pattern, which steps down through simpler retries, is designed so that server tools are not run twice.